**Denying or asking about an MCP tool based on one argument**

Sometimes an MCP (Model Context Protocol) tool call should be denied, or should prompt for approval, depending on the value of a single parameter. Settings files gained that ability on December 17, 2026, in Claude Code 2.1.352, which began accepting deny and ask rules scoped to one parameter. Such a rule puts `parameter:pattern` in parentheses after the tool name, as in this rule on the `repo` parameter:

```
mcp__github__create_pull_request(repo:acme*)
```